**Sidebar, archived and program-started sessions on an SSH host**

A session that a program launched on the host, for instance through `claude -p`, can be absent when a user looks for it in a Claude Desktop SSH remote session. The same goes for a session that the app already holds for that host, so look in the sidebar and among archived sessions. Either origin explains a gap in the saved sessions that `/resume` lists.